Letting someone outside an organization read a doc without signing up first is the purpose of a Claude update dated Dec 14, 2026. As of that date, a person with no Claude account can open most new docs when they have been shared using "Anyone with the link". Anthropic filed the announcement in the Claude changelog under Artifacts, with the title "Claude Docs links can now open without an account".